**Q: MCP already has `server/discover`. Doesn't that make Server Cards redundant?**

No, because `server/discover` comes too late to tell a client where a server is. It is a runtime RPC in the Model Context Protocol, and it becomes available only after the client already knows where to connect. SEP-2127, the proposal created on 2026-01-21 that introduced MCP Server Cards, starts from this gap: clients need an out-of-band way to discover remote servers before they choose or open a transport. A Server Card is a static metadata document about a server that can be read without a connection, so it covers that earlier step. Without such a mechanism, discovery, integration and optimization scenarios all run into friction.